**I'm translating Claude Tag API errors for an internal help page. What are the English strings for `cmek_not_ruled_out`?**

There are two. Braces stand for text that differs between responses:

```text
{field}: entries cannot be added through this API for an organization that may use customer-managed encryption keys
```

```text
this API stores no {credential or domain} for an organization that may use customer-managed encryption keys
```

Keep the "may use" when you translate. The messages for the related code `cmek_operation_unsupported` say "uses" in that position and are otherwise identical. `cmek_not_ruled_out` is a `400` Bundle error in the Claude Tag API beta (Claude Enterprise organizations only). It means that the organization uses customer-managed encryption keys, is approved for them, or has a setup in which Anthropic can't rule them out.